Thinking, the Claude API feature for reasoning before an answer, supports these models: `claude-fable-5-2`, `claude-mythos-5-2`, `claude-fable-5-1`, `claude-mythos-5-1`, `claude-fable-5`, `claude-mythos-5`, `claude-mythos-preview`, `claude-opus-5-6`, `claude-opus-5-5`, `claude-opus-5`, `claude-sonnet-5-6`, `claude-sonnet-5-5`, `claude-sonnet-5`, `claude-haiku-5-5`, `claude-haiku-4-5-20251001`, `claude-opus-4-8`, `claude-opus-4-7`, `claude-opus-4-6`, `claude-sonnet-4-6`, and `claude-opus-4-5-20251101`. That is twenty model IDs across the Fable, Mythos, Opus, Sonnet and Haiku families.